A media company on a Claude Enterprise plan built a plugin around its style guide. Aisha, who owns the rollout, has two groups to serve. Writers and producers use claude.ai chat and Cowork. The web developers use Claude Code in sessions that don't sync from a claude.ai account.

Her case calls for both rollout routes together. Organization settings on claude.ai put the plugin on members' accounts, which covers the people in chat and Cowork. That route misses terminal sessions that don't sync from an account, so Claude Code managed settings fill the gap by installing the plugin on the developers' machines.

On Team and Enterprise plans, Aisha uses one Git repository for both. She adds it in organization settings and sets the plugin's availability, then registers the same marketplace with `extraKnownMarketplaces` and installs the plugin with `enabledPlugins`.